**Letting a request proceed after a thinking-block mismatch**

Sometimes a Claude API request should go through even though an earlier message, the system prompt or the `tools` array changed after Claude Sonnet 5.5 produced a thinking block. A beta setting handles this by discarding the outdated block and noting the discard in `input_transformations`, so the drop is not silent. The cost is that Claude Sonnet 5.5 continues without that reasoning. Enable it with the `thinking-binding-controls-2026-08-01` header and `thinking.block_binding.prefix_mismatch_behavior` set to `"drop_block"`; `"error"` would reject the request. Python SDK arguments for `client.beta.messages.create`:

```python
betas = ["thinking-binding-controls-2026-08-01"]
lenient = {
    "type": "adaptive",
    "block_binding": {"prefix_mismatch_behavior": "drop_block"},
}
```